Computer use is a way for Claude, through Anthropic's Messages API, to operate desktop software that has no API. Claude works the application as a person would: it looks at screenshots, then decides what to click and which text to type. Consider an old drawing manager with no API and no command line, where an employee clicks through the same screens every Friday to export PDF plot sets. With computer use, Claude can work through those windows and buttons to produce the export.